**Activity resumes though the client sent nothing**

Three calls are waiting, your client hasn't replied to any of them, and the thread switches back to `running`. This is expected in Claude Managed Agents (beta) when async tools are enabled, the setting under which the agent continues while its calls are open. Answering just one of the three could be followed by the same change. The assumption that no longer holds is an older one about idle threads: that nothing runs at `requires_action` until every call has an answer.